A product designer is building an analysis tool and dreads hand-writing separate model instructions for every kind of task her users might bring. She wonders whether a model could write those instructions itself. Hebbia, the AI platform for knowledge work, does this through meta-prompting, which means creating prompts that generate other prompts. According to Anthropic's Hebbia case study, meta-prompting is a cornerstone of Hebbia's approach and allows it to automatically generate optimal prompts for different types of analysis tasks. As for the model, Hebbia Product Manager Divya Mehta said, "All of our meta-prompting in Hebbia is done using Sonnet," referring to Claude Sonnet without giving a version number. In Hebbia's design, the platform produces the prompt for each type of analysis, so users do not need to master prompt engineering.